# How to Turn a Request into a clinical-note-extract Schema

The healthcare plugin in Anthropic's anthropics/healthcare repository includes clinical-note-extract, a skill that extracts structured values from clinical notes. Step 1 of the skill converts what the user asked for into a precise schema object, which Step 2 then executes. The schema is meant to stay small, so most fields end up with only a description.

1. **List the variables, one value each.** A field in the schema holds a single value. Go through the request and give each variable its own entry.

2. **Handle lists in two passes.** A request such as "all medications" does not fit in one field. Extract the list as free text first, build a per-item schema from that list, and run the extraction again.

3. **Write a `desc` for every field.** This key is required. It is one line stating what counts as the variable, and the extraction worker, the subagent that reads the note, works from it.

4. **Use the note's vocabulary.** The skill advises phrasing `desc` in the language of the note instead of the language of the schema. By its account, "Primary diagnosis as the clinician stated it" extracts better than "ICD-10-CM code for primary dx." A line from the skill's sample schema follows that advice:

   ```json
   "desc": "primary diagnosis as the clinician stated it"
   ```

5. **Confirm before extracting.** The skill has Claude present the finished schema back as a table and get confirmation on it. Step 2 starts only after that confirmation.